An API key for the Claude API can be supplied through the environment, where the `ant` command-line tool and the Anthropic SDK find it without further configuration. Running `export ANTHROPIC_API_KEY="sk-ant-..."` makes the key available in the shell session you have open; it doesn't set it for every new shell. The variable name both tools look for is `ANTHROPIC_API_KEY`.